`/v1/agents`, `/v1/sessions` and `/v1/environments` are the endpoints to which the data-handling status of Claude Managed Agents (beta) applies. That status has two parts. The product is not eligible for zero data retention (ZDR), apart from self-hosted Managed Agents under Legacy ZDR, and it is not eligible for HIPAA, a rule that extends to all Managed Agents sub-features.

```
/v1/agents
/v1/sessions
/v1/environments
```